**Limits of the is-this-a-problem skill**

The `is-this-a-problem` skill in the product-legal plugin of Anthropic's claude-for-legal repository is built for fast triage and lists cases where it should not be used. A question that is actually complex, meaning it raises multiple issues or falls in a novel area, is routed to launch-review or feature-risk-assessment. A request phrased as "can you review this PRD" (product requirements document) is launch-review work and not triage.